Claude Haiku 5.5 is estimated to cost $3,610 USD per month to moderate text for a social media platform with 1 billion posts per month. The estimate is priced per MTok, meaning per million tokens. Input accounts for 28,600 MTok at $0.10/MTok, which is $2,860. Output accounts for 1,500 MTok at $0.50/MTok, which is $750. Adding $2,860 and $750 gives the monthly total, though actual costs might differ from Anthropic's estimate.